The CB Insights listing in the Claude marketplace describes what its plugin draws on. It cites 11M+ double-validated company profiles, coverage of recent equity deals that it calls "leading," proprietary taxonomies, unique scores, hidden signals and over 20 years of technology research. The stated purpose of these resources is to help users identify and analyze relevant, high-potential companies.